**How quickly did Rakuten get agents live on Claude Managed Agents?**

Each one was live within about a week, according to Anthropic. Rakuten used Claude Managed Agents to ship specialist agents across four areas: product, sales, marketing, and finance. The one-week figure is approximate and applies to each agent.

Claude Managed Agents is Anthropic's suite of composable APIs for building and deploying production-grade agents, pairing an agent harness with production infrastructure. Anthropic cites Rakuten as one of several customers that are already shipping agents in production with it, alongside Notion, Sentry, Asana, and Atlassian.